**`thread_limit_error` versus `unknown_error`**

`thread_limit_error` is specific: a workflow run in Claude Managed Agents (beta) went over its limit on the agents that a workflow starts. A workflow is the program an agent writes to run many agents, and a run is one execution of it. `unknown_error` is broader. It means the server could not continue the run, or the run went over one of the server's other limits on workflows. Both are types of an `error` result.